**`streamHandlerExecutor` threads stay taken for a stream's lifetime**

`streamHandlerExecutor` runs the handlers of async streams in the Anthropic Java SDK, and every async stream keeps one of its threads until the stream ends. That matters if the executor is bounded, meaning it has a limited number of threads, and is also passed to `completionExecutor`, which starts async requests and processes their responses. A few open streams could then occupy every thread and delay all other async Claude API calls. Don't give the two options the same bounded executor.